**Q: The init examples I've seen for Zoom's embedded meeting client pass a handful of options. Am I right that only the container is mandatory?**

Yes. In Zoom Meeting SDK Web Component View, `client.init()` has a single required option, `zoomAppRoot`. Its type is `HTMLElement`, and it is the container element for the meeting UI. A call with only the required option looks like this:

```javascript
const meetingSDKElement = document.getElementById('meetingSDKElement');

await client.init({
  zoomAppRoot: meetingSDKElement,
});
```

The Component View skill in the partner-built Zoom plugin for Claude lists the remaining options, such as `language`, `debug` and `patchJsMedia`, in separate display, media and customization groups outside the required table.